**Q: Since the claude-api skill's eval scaffold hashes the harness, I figure it's locked down and safe to run unattended. The hash is my security control, right?**

It isn't. The harness-integrity sha in `runner-scaffold.mjs`, recorded when you pass `--approve-harness`, works only as a change detector for the files it digests. It does not cover `node_modules/`, and it does not cover other files missing from the `harness_paths` list in `_state.json`, so edits there go unnoticed by the gate. When the hillclimb loop (`/claude-api hillclimb`, which tries variants of your Claude app round after round) allowlists the runner command for unattended rounds, that allowlist entry is the security boundary. Judge unattended execution by what that entry permits.